# A conversation before applying through a vendor

Priya runs IT at a manufacturer whose engineers use a coding assistant built on Claude. The assistant's vendor asked the company to apply to Anthropic for Enterprise Frontier Safeguards (EFS), which is in beta, and sent a link to the Verification Portal, Anthropic's site for program applications. She talked it over with Tomas, an Organization Admin.

**Priya:** We have three Claude organizations. Is that three applications?

**Tomas:** One. A company applies once for the whole company. What we do owe the process is a decision about which of the three applies, made before anyone opens the link.

**Priya:** The link arrived on Monday. Can we use it on Thursday?

**Tomas:** It will have expired, because these links last about an hour. We choose the organization first and then ask the vendor for a new link.

**Priya:** A friend's company got a similar request but has never had a Claude organization. Are they stuck?

**Tomas:** No. They open their link, create an organization and select **Company or organization**. An individual account can't apply.

**Priya:** Is there anything on the form that could trip us up?

**Tomas:** If it asks how we're applying, we pick **From a platform's link**. In the portal's wording, our vendor is a platform or partner.

**Priya:** How do we hear back?

**Tomas:** Anthropic sends the decision by email, and the review can take several weeks. I'll still watch the application's page in the portal, because it shows when to expect the decision and lists anything that we have to answer or try again.